# Three Ways Outreach Reads as Empty or Automated, Compared

The gotchas file for outreach-composer, a skill in Anthropic's Small Business plugin, contrasts bad and good handling of common outreach mistakes. Three of them occur at different moments: before the first draft, between messages and after a reply.

| Moment | Bad approach | Good approach |
|---|---|---|
| Before drafting | Claude writes a well-structured, entirely generic email. | Claude checks the shared voice profile and, if it is empty, asks for samples of the owner's writing. |
| Follow-up | The message says, "just following up on my note below. Let me know your thoughts!" | The message adds a relevant result not mentioned before. |
| After a reply | The sequence runs on schedule regardless of replies. | The sequence stops and the owner takes the thread. |

The first mistake loses the owner. A competent but generic draft confirms the fear that the email will sound like a bot, and the owner returns to writing by hand. The remedy is one request: "Can I read your last 20 sent emails to customers? Or paste me three you were happy with." Every later draft inherits the benefit of that step.

The second mistake costs goodwill with the recipient. An empty nudge such as "Just bumping this to the top of your inbox" shows that the sender wants attention with nothing to add, and it converts poorly. The skill's better example mentions that Corwin & Bay went from 9 separate contracts to 1 and came out 14% cheaper. A touch that does not earn its place is not sent.

The third mistake exposes the automation. According to the file, nothing says "automated" more clearly than a "just following up" arriving two days after the recipient answered. Any reply halts the sequence, including an out-of-office message until it expires.